A developer at a bike-share company has a help chat built on Claude that can recite the pricing rules written into its prompt. It cannot tell a rider what a particular trip cost, because that number lives in a billing system and changes all day.

Client-side tool use in the Claude API fits this gap. It lets Claude take actions and retrieve information dynamically by signaling that the developer's application should run a tool. Anthropic's customer support example does this for a car insurance chatbot, which generates quotes through one tool named `get_quote`.

The work begins with an inventory: write down every external tool or API that the prompt should use. For the bike-share chat, that list might hold a trip-cost lookup. Each entry then gets a tool definition, passed in the `tools` parameter of `messages.create`, and application code that carries out the request.